The Claude Enterprise plan's 500K context window is the expanded space for material that an organization can give Claude to work with. In its September 10, 2024 announcement, Anthropic said this window is equivalent to hundreds of sales transcripts, dozens of 100+ page documents, or medium-sized codebases. Anthropic also said that ingesting knowledge enables Claude to provide deep, function-specific guidance.